A site reliability lead was browsing a public repository late one evening when she opened a file describing a deploy slowdown, complete with a responder's name and a timestamp. She wanted to know whether it recorded a real outage.

It does not. The anthropics/oncall-kit repository keeps fictional incident threads as test fixtures under `test-fixtures/corpus/threads/`, and the file she opened, `INC-2039.md`, says so in its heading:

```
# INC-2039 — 2026-06-14 (FICTIONAL — test fixture)
```

The thread models a short incident record. An `alerts-bot` message reports `deploy-lag` firing at 14:38, and Priya Shah acknowledges it with "on it." She lists her investigation steps, names the root cause ("migration step slow; deploys queued behind it"), gives the fix ("split migration"), and at +31m writes that metrics are back to baseline before resolving.